Priya, a backend developer at a logistics firm, has written her first MCP (Model Context Protocol) server in Python. To check whether its tools work, she has been wiring it into a half-finished chat application and typing prompts, which is slow and makes it hard to tell whether a bug lives in the server or in the app.

The Python MCP SDK ships with a tool built for this: the MCP Inspector. It runs in a browser and lets her debug and test the server in real time, with no full application involved. With her Python environment activated and Node.js 22.19 or later installed, she launches it against her server file:

```
mcp dev mcp_server.py
```

From the browser she can connect to the server and exercise its tools directly.